A Managed Agents session is created from Rust with `POST /v1/sessions` via `create(SessionCreateParams)`, a beta call in the Anthropic Rust SDK. It is then read with `GET /v1/sessions/{session_id}` via `retrieve(SessionRetrieveParams)`, changed with `POST /v1/sessions/{session_id}` via `update(SessionUpdateParams)`, or archived with `POST /v1/sessions/{session_id}/archive` via `archive(SessionArchiveParams)`. Each of these yields `BetaManagedAgentsSession`. Deleting uses `DELETE /v1/sessions/{session_id}` via `delete(SessionDeleteParams)` and yields `BetaManagedAgentsDeletedSession`, while `list(SessionListParams)` on `GET /v1/sessions` yields `Page<BetaManagedAgentsSession>`. The resource for all of this is `client.beta().sessions()`.

```rust
// params is a SessionCreateParams
client.beta().sessions().create(params).await
```